**Pointing to an MCP icon by URL or embedding it as data**

An icon in the Model Context Protocol (MCP) can be referenced by URL or embedded as a base64-encoded data URI. In either form the value is a standard URI placed in the required `src` string, while `mimeType` and `sizes` are optional strings. These three properties make up the `Icon` interface from the proposal SEP-973 (created 2025-07-15), which records the accepted design and not later revisions. A minimal TypeScript value needs just one property:

```typescript
const icon: Icon = { src: "https://example.com/icon.png" };
```